Getting help with CI triage and response outside work hours requires tools that Claude can reach without a person making the request. Anthropic says Claude can identify problems and assist in fixing them, provided the team has given the Slack channel shared, admin-attached connectors to its runbook, monitoring tools and deployment history. Personal connectors cannot fill this role because they don't run unattended. The scenario, an #on-call channel, illustrates shared connectors in Claude Tag.